**CONTRIBUTING: building the study-buddy app locally**

Our flashcard app talks to Claude through Claude for Foundation Models, a beta Swift package for Apple's Foundation Models framework.

**Tools.** Install Xcode 27 and target iOS 27, macOS 27, visionOS 27 or watchOS 27. Each is a beta, and these are the OS releases in which the framework supports server-side language models.

**Dependency.** A new module that needs Claude relies on this entry in `Package.swift`:

```swift
dependencies: [
  .package(url: "https://github.com/anthropics/ClaudeForFoundationModels.git", from: "0.1.0")
]
```

In Xcode, the equivalent is File > Add Package Dependencies… with the same repository URL. List `ClaudeForFoundationModels` among the target's dependencies afterward, and import it next to `FoundationModels`.

**Credentials.** App Attest, one of the two ways to ship, doesn't work in the Simulator. For development without it, get a Developer API key from the Claude Console, scoped to one workspace, and expose it as the `ANTHROPIC_API_KEY` environment variable. That key serves development. A shipped build calls for App Attest or a proxy on our own back end.

**Smoke test.** This snippet confirms that the dependency, imports and key all line up:

```swift
import FoundationModels
import ClaudeForFoundationModels

let model = ClaudeLanguageModel(
  name: .sonnet5,
  auth: .apiKey(ProcessInfo.processInfo.environment["ANTHROPIC_API_KEY"] ?? "")
)

let session = LanguageModelSession(model: model)
let response = try await session.respond(to: "Plan a 4-day trip to Buenos Aires.")
print(response.content)
```

It builds a model from the `.sonnet5` constant and the key in the environment, opens a session on that model, awaits one reply and prints the reply's `content`. If the variable is unset, the `?? ""` fallback passes an empty string as the key, so check your environment first when the call fails.